**The list version you used isn't offered in the Console**

After matching a customer against an Enterprise Frontier Safeguards (EFS) eligibility list, you may find that version absent from the Claude Console. The first move is to repeat the match using the newest list. A different problem is having nowhere to record the match at all. In that case, use the API to mark the customer you found on the list. Both situations concern the Console control named **Eligibility list version**.